**Do streaming refusals apply on Bedrock, Google Cloud and Foundry?**

*I thought mid-stream refusals were specific to Anthropic's own API. We reach Claude through Amazon Bedrock and Microsoft Foundry, so can I leave out the handling?*

Keep the handling. Streaming refusals, where a safety classifier stops a response as it streams, are available through the Messages API for all models on these platforms:

* Amazon Bedrock
* Amazon Bedrock (bedrock-runtime)
* Claude Models on Google Cloud (Anthropic managed)
* Claude Models on Google Cloud (Google managed)
* Microsoft Foundry

They are always on in the Messages API, so check for `stop_reason` `"refusal"` when each stream ends. Managed Agents is a separate matter: its support for streaming refusals is listed only for the Claude API and Claude Platform on AWS, where it's in beta.